# Self-check: raw HTTP and the Claude Messages API

Try each question before reading its answer.

**1. Name two situations that call for raw HTTP requests, such as cURL, to the Claude API.**

One is a developer who needs raw HTTP. The other is a project in a language with no official Anthropic SDK.

**2. A colleague extracts Claude's reply from the JSON with a `sed` pattern. What is the risk?**

JSON strings may contain any character. A quote, an escape or multi-line content will break regex parsing, whether it's done with `sed` or `grep`. Use `jq`.

**3. In a non-streaming response saved in `$response`, what kind of value is `content`, and how do you print all of its text?**

It is an array of blocks, so filter to those with `type == "text"`:

```bash
echo "$response" | jq -r '.content[] | select(.type == "text") | .text'
```

**4. A streamed response arrives as Server-Sent Events. Which event carries the message `id`?**

The `message_start` event carries it. Its `message` object has an `id` like `msg_...` and `"type":"message"`.

**5. A client sees `"content_block":{"type":"text","text":""}` and reports an empty reply. Is it right?**

No. That value belongs to `content_block_start`, which opens a block at an `index` with an empty `content_block`. The text comes afterward in events like this one:

```
data: {"type":"content_block_delta","index":0,"delta":{"type":"text_delta","text":"Hello"}}
```

**6. How does the client learn that block 0 is complete?**

It receives a `content_block_stop` event with the same index: `{"type":"content_block_stop","index":0}`.